**How do I get the effective Claude Tag settings for a Slack channel, counting whatever it picks up from the workspace or org defaults?**

Retrieve the channel with `include_inherited` set to `true`. The Claude Tag API (beta, Claude Enterprise only) then returns the settings that apply there, combining the channel, its workspace, and the organization-wide Slack defaults. In the Python SDK:

```python
import anthropic

client = anthropic.Anthropic()

channel = client.beta.organization.claude_tag.slack_channels.retrieve(
    "slch_011CZkZmRt4vNq8sHbYw2KdX",
    include_inherited=True,
)

print(channel.settings.instructions)
```

The first argument is the channel's `slch_` ID. The parameter is spelled differently in some SDKs: Java and PHP use `includeInherited`, while C# and Go use `IncludeInherited`. Set `ANTHROPIC_API_KEY` to an Enterprise Admin API key with the `read:claude_tag` scope.